# Where the record of Claude Tag's work is kept

Claude Tag is Claude working in a team's Slack channels through its own accounts in the team's tools, available on Team and Enterprise plans. Its Activity page, under Claude Tag in Organization settings, gives an organization-wide view of three things: scheduled work, memory files, and an hourly export of the network calls Claude Tag made through Agent Proxy. Owners can open the page. The built-in Admin role cannot.

The Activity page does not log every task and its requester. That record is spread over several places, including these.

**The Slack thread.** The plan, the progress and the result appear where anyone in the channel can read them. When a task used a member's personal connectors, the thread holds the result Claude posted, and the detailed work sits in a session that only that member can open.

**The work itself.** Posts come from the Claude app. Commits and pull requests show the Claude GitHub App and link back to the Slack thread. Access to a published artifact follows access to the channel it came from, and no share setting exists to change that.

**Each connected system's log.** The organization provisions Claude Tag's service accounts, so an action taken through a connection lands in that tool's audit log like any user's action, under the service account. Work done with a member's personal connectors carries that member's name instead.

The Claude organization's own audit log is a different kind of record. It is read through the Compliance API and covers admin changes rather than tasks: workspace disconnects, scope removals, and whatever channel managers change.